**Who does what when one user profile covers an application in EFS**

Three parties take part in setting up Enterprise Frontier Safeguards (EFS) with one user profile for a whole application on Claude Platform. This path is open to platforms that hold the key and bucket and answer No about their end users. The description below assumes that the application has no approved user profile yet.

**The Claude Console** might pose a question about your end users, either while you create a workspace with EFS on or when you turn on EFS for the workspace. Its asking or not asking sets your route. If it asks and you choose **No** with EFS selected, the Console creates or selects the profile for you, and that profile is marked as non-promptable. If it never asks, you create an `application` user profile yourself and request EFS approval for it.

**Anthropic** grants the approval. A profile that came from the Console's **No** answer isn't approved by that answer alone, so you wait. Your Anthropic account team takes approval requests and follow-up questions. With no account team, write to the Anthropic sales team through https://claude.com/contact-sales.

**Your engineers** handle the rest. After a **No** answer, they copy the profile's ID from the **User profiles** page in the Console. They send all requests through the workspace with EFS on and put the ID in the `anthropic-user-profile-id` header of each one.

Customer attribution also falls to your side. One shared profile gives no way to distinguish one customer from another, so your logs should pair each message ID with whatever ID you already use for that customer.